An old runbook at a grocery delivery startup tells new engineers to create a key with `read:compliance_org_settings` before reading Claude's enforced settings. The newest hire can't find that option when creating a key. He borrows an older key that has only that scope and receives 403 Forbidden.

The runbook is out of date. Before June 30, 2026, the Compliance API's effective organization settings endpoint (`GET /v1/compliance/organizations/{org_uuid}/settings`) required the separate `read:compliance_org_settings` scope. That scope has since been retired. It can no longer be selected or granted at key creation, and a key carrying only it gets a 403.

The fix is to create a new Compliance Access Key with `read:compliance_org_data`, the scope the endpoint now requires, and to update the runbook to name it. The older key still appears in the response's `api_keys` array for audit and cleanup visibility, although its scope grants no access.